**How to find an account and fetch its data with the Common Room account-research skill**

The account-research skill in the partner-built Common Room plugin gives Claude a fixed order for getting from a company name to its data. An Organization is the object that represents a company in the Common Room workspace.

1. **Load the user.** Fetch the `Me` object to get the title, role, personas and segments of the person asking. Their own segments ("My Segments") are the default scope for queries unless they request a broader view.
2. **Search the whole workspace for the account.** The account lookup is not limited to My Segments. Find the Organization by domain with `companyWebsite` or by name with `companyName`. When the account exists but falls outside My Segments, tell the user.
3. **Match exactly, then partially.** Try an exact match first. If it returns nothing, try a partial match, and confirm the result with the user before proceeding.
4. **Fall back to Prospector.** No match at this point means the company isn't in the workspace. Do not stop there. Look the company up by its domain in Prospector, which holds only companies that aren't in the workspace. A user who supplied only a company name has to be asked for the domain.
5. **Check the available properties.** For an account that was found, call commonroom_get_catalog to learn which Organization properties this workspace has.
6. **Request only what is needed.** Call commonroom_list_objects with just the `properties` that the question requires.